**I figured Claude in Slack wipes its memory once a task is done. Is that right? And could something from one channel leak into another?**

It doesn't wipe it. Claude Tag, available in beta on Team and Enterprise plans, relies on remembered context to get its work done, so channel and workspace memory is kept after a task ends. As for crossover, both memory and activity respect channel boundaries. A private channel set up for legal work, for instance, keeps its memory separate from an engineering channel. Note that channels do inherit the memory of the levels above them, meaning the workspace and the organization. If something shouldn't be retained, admins can review what Claude remembers and delete it.